Three volunteers are joining a community nonprofit's web project next week, and Amara wants their laptops ready without walking each of them through the same commands. The example `setup-dev` skill in the claude-code-setup plugin's skills reference onboards new developers. It bundles a script, `scripts/check-prerequisites.sh`, in `.claude/skills/setup-dev/`, and its `SKILL.md` gives Claude this sequence:

```
1. Check prerequisites: `bash scripts/check-prerequisites.sh`
2. Install dependencies: `npm install`
3. Copy environment template: `cp .env.example .env`
4. Set up database: `npm run db:setup`
5. Verify setup: `npm test`

Report any issues encountered.
```

The frontmatter sets `disable-model-invocation: true`, the setting meant for skills with side effects, so only a user can start it. Each volunteer types `/setup-dev` in Claude Code. Claude is told to check prerequisites, install packages, create the `.env` file, set up the database, run the tests and report any issues.